**For my architecture diagram: where are Claude spans born, and what moves them?**

*I'm drawing boxes and arrows for our telemetry flow and I don't know where the Anthropic SDK's job stops.*

Draw two boxes inside your application. The first is the Anthropic SDK, which emits the OpenTelemetry spans (records of individual operations) for its requests and for the tool uses that the tool runner runs. The second is your application's OpenTelemetry exporter, the component that sends spans to a destination. The arrow out to your observability platform starts at the exporter. So the SDK's job is emitting spans in your application, and delivery is the exporter's job. A console exporter prints the spans, while an OTLP exporter that points to your observability platform sends them there.